A volunteer coordinator at a food bank has to brief new helpers on Saturday. She wants to build the talk with Claude and keep adjusting it until the last minute. One board member has asked for a PowerPoint copy, and another wants a PDF.

Claude Slides covers all of this. It creates presentations that she can edit and present in Claude, and it exports them to PowerPoint or PDF. She asks for the deck in the unified Claude experience, the setup in which chat and Claude Cowork share one conversation.

On Friday night she fixes a slide herself or tells Claude what to change. On Saturday she presents from Claude. Afterwards she exports a PowerPoint file for the first board member and a PDF for the second, or shares the deck by link.